Kenji runs a yoga studio, and his tech-minded nephew has found tidy developer documentation for the studio's booking software. The nephew figures Claude can simply write custom code against it.

That isn't how the build-connector skill in Anthropic's small-business plugin works. Under the skill's rule, repeated in its `discovery.md`, even a clean documented API found during discovery is context, not a build path. Claude looks for an API to understand what is technically possible, noting things such as the auth method, rate limits and whether the owner's plan includes API access, but it doesn't hand-build against one.

The build path is Zapier, or a scheduled export when Zapier lacks the tool. A scheduled export is a report or CSV that the software sends out on a timer. If Claude has no native connector for Kenji's booking software, those are the two routes to build on, however good the documentation is.